The error code `api_key_not_restricted_to_organization` appears in `error.details.error_code` on a Compliance API 400 of type `invalid_request_error`, with this message:

```text
The Compliance API is on for this organization and off for its parent organization, and this key is not restricted to this organization. Create a new key restricted to this organization.
```

It means that the key was created in a linked Claude Console organization with Enterprise Frontier Safeguards before the Compliance API turned on for that organization alone. Such a key can cover every organization under the parent. Create a new Console Admin API key in that organization and resend; the new key is restricted to it.